**An excluded command hits file limits on Linux**

Gareth runs Claude Code on a Linux build machine with `CLAUDE_CODE_SUBPROCESS_ENV_SCRUB` set. He had listed his build tool in `excludedCommands`, yet after an update the tool couldn't read a toolchain folder or write to its output folder.

On Linux, Claude Code 2.1.359 (January 5, 2027) changed `CLAUDE_CODE_SUBPROCESS_ENV_SCRUB` to apply the `sandbox.enabled` file limits, even to `excludedCommands`. With the variable set, a place on that list doesn't exempt a command from the file limits.

Gareth allows the paths explicitly, in user settings:

- `sandbox.filesystem.allowRead` for the toolchain folder that the tool reads
- `sandbox.filesystem.allowWrite` for the output folder that it writes

This change is specific to Linux.